**Allowing uploads for conversations we've already approved: good idea?**

*Plan: keep a set of trusted `session_id` values and wave through any file frame that matches.*

Skip that plan. On an Inference hooks file frame (Claude Enterprise only; file checks are in beta), `session_id` is whatever conversation identifier the app sent, or `null` when there is no session. It doesn't prove that the conversation exists or that it belongs to the uploading member, so no rule should rest on it.

Your AI security server should decide from the upload details. The frame has `type` set to `"file"` and a `file` object, while `messages` and `model` are absent. Branch before touching them:

```python
if frame["type"] == "file":
    upload = frame["file"]
```